**Questions and answers: which Claude Platform products count as promptable offerings?**

Claude Platform classifies products built on Claude as promptable or non-promptable, based on what end customers can do with them. These answers assume typical versions of each product.

*We only resell API access. Which class is that?*
Promptable. Customers of a model gateway or reseller submit their own prompts, and Claude's responses pass through to them. An agent or app builder falls in the same class, since customers author instructions for their own agents and receive whatever those agents produce.

*Our tool outputs only code.*
A coding assistant is a typical promptable offering. Customers can describe any feature, fix, or script, and the tool gives back code with explanations.

*What if the result is a video or a document?*
A video generator that turns any described scene into a video is promptable. So is an open-ended drafting tool, where the customer asks for a document, directs edits anywhere in it, and can steer the text to any subject.

*Can a summary product be promptable?*
Yes. A document or podcast summarizer is promptable when Claude follows instructions that a customer put in the file or episode. It is non-promptable when it just summarizes the linked material. A meeting recap is non-promptable while the developer alone writes instructions that customers cannot extend or alter. It is promptable when tailoring instructions in their own words, prompting edits, or opening a chat gives customers open-ended output.

*Our assistant reads only a company's documents.*
If customers ask freely and see Claude's answers as written, it is promptable. Being non-promptable requires answering solely from sources you control, checking every reply against them, and declining all else.